**Q: After my function finishes, how does Claude know which call the output belongs to? Should I generate a fresh ID for the result?**

Reuse the ID you were given. When the Claude API returns a tool call, its `tool_use` block has a unique `id`. You answer with a `tool_result` block placed in a message with the `user` role, and that block's `tool_use_id` must match the `id` of the earlier `tool_use` block. In Python:

```python
result = {"event_id": "evt_123", "status": "created"}

result_message = {
    "role": "user",
    "content": [
        {
            "type": "tool_result",
            "tool_use_id": tool_use.id,
            "content": json.dumps(result),
        }
    ],
}
```

Here `tool_use` is the block found in the previous response's content, and `json.dumps` turns the result dictionary into a string for `content`.